**Plugin installs and npm sources in Claude Code 2.1.286**

Plugin installation in Claude Code became stricter in version 2.1.286 (September 30, 2026). Two rules were introduced. First, an install was refused when its npm source was a git repository or a folder. Second, a plugin's dependencies were installed only from registry packages. Authors who distribute a plugin through an npm source therefore can't point that source at a repository or a directory.